**The system prompt's two jobs when there's no prefill**

The system prompt is the `system` field of a Claude Messages API request. It takes over two jobs from a prefill, which is `assistant` text placed last in `messages`. Describing a format there gets an output format other than schema-following JSON. Asking there for a direct answer removes the preamble. In both cases `messages` ends with a `user` message. A prefill guarantees how the response starts and a system prompt instruction doesn't, so code should check the text that comes back.